A support engineer is debugging a puzzling block: a site was granted to one specific job, yet the job cannot reach it and no approval prompt appears. He needs to know which rule wins.

The Anthropic Sandbox Runtime evaluates a connection in a fixed order:

1. A `network.deniedDomains` match denies.
2. A `network.allowedDomains` match allows.
3. `network.strictAllowlist` denies.
4. A match in the list registered for the id the connection presents allows. This is the per-command list set with `registerCommandNetworkLists`.
5. The ask callback, the optional second argument to `SandboxManager.initialize`, decides if there is one. Otherwise the connection is denied.

The job's grant sits at step 4, so a `deniedDomains` entry or `strictAllowlist` denies before the grant or the callback is reached. He checks those two settings first.